**Decision guide: limiting what Claude can do with your saved logins**

Claude's saved logins, in beta and rolling out gradually on Pro, Max, and Ultra plans in the US, let Claude sign in to websites on your behalf. A login set to "Always allow" can be used without asking you. The right control depends on what you want to stop.

**You want Claude to ask before using any login, and you use Claude Duet.** Selecting "Delete data" in Claude Duet switches off "Always allow" for all your logins, so Claude asks before using them again. Don't choose it to erase them. Claude and Claude Duet draw on the same saved logins, and "Delete data" doesn't remove them.

**You want one login gone.** Select it in Settings > Capabilities > Saved logins and choose "Remove." The password, site, and username are deleted for good. Sessions already open on that site stay signed in.

**You see activity you don't recognize.** Take three steps: select "Log out of all devices" in Settings > Account, which makes Claude ask before using any "Always allow" login; remove the login; and change your password on the site itself.

**You want to know when a deleted password is fully gone.** Anthropic keeps encrypted backups of the saved-logins database so it can recover the data after an outage. Passwords that were removed, replaced, or expired can persist in those backups for up to about three weeks.